While Claude Code's auto mode classifier is reviewing commands, you can have the Bash and PowerShell rules in `permissions.allow` switched off; `autoMode.classifyAllShell` does that. Giving the classifier allow and deny rules of your own is done through `autoMode`. Project settings (`.claude/settings.json`) and local settings (`.claude/settings.local.json`) are outside the scope of these two keys, which is user or managed settings.